**Q: Isn't a model grader always smarter than a script? My Claude app has to return valid JSON, and I figured another model should decide whether it did.**

**A:** For that check, use the script. When grading an eval of a Claude app, prefer a programmatic check wherever one exists, and parsing the output settles JSON validity directly. An LLM judge, meaning a model that scores outputs against a rubric, is convenient and usually reasonable, so it has a place where code cannot decide. It has two weaknesses, though: it can be gamed, and it can fixate on surface features of the output instead of the quality you care about.